A consultant is advising the founder of a coffee equipment company that sells to cafés and restaurants through salespeople who earn a share of each order. While browsing the Claude marketplace, the founder found a plugin called Velocity for Shopify and asked what Velocity is and whether it fits a business like theirs.

The plugin's listing answers both questions. It describes Velocity as a Shopify app for B2B (business-to-business) brands that sell through sales reps, and it says that Velocity calculates commission on every order. The founder's company sells to other businesses and relies on reps, so it matches the audience that the listing names, provided that its store runs on Shopify. The consultant also separates the two products: Velocity is the app that calculates the commission, and the plugin is used to manage reps, teams, customer ownership and commissions in Velocity.